Luis owns two clothing boutiques on Shopify, each selling from its own shelves. His combined stock total looks comfortable, yet one shop keeps running out. The inventory-planner skill in Anthropic's Small Business plugin totals stock across locations only if the owner sells from one pool. Otherwise stockouts happen per location and a total hides them, so Luis's two shops are not added together. The skill also measures velocity, the rate at which an item sells, at the variant level rather than the product level. Its own example explains the reason: a shirt that sells fine in medium and never in XL looks healthy at the product level, and only the variant figures show the difference.